**Which credentials win in `ant`: environment or profile?**

Two sources of credentials can be present at once when the `ant` CLI calls the Claude API: an `ANTHROPIC_AUTH_TOKEN` or `ANTHROPIC_API_KEY` value in the environment, and a named profile chosen on the command line. On the latest version of `ant`, the chosen profile takes precedence over both variables. The choice covers that single command, and it is made with the global flag `--profile`.

```bash
ant beta:agents list --profile work
```

`work` is an example profile name.